**Writing an on-call runbook: in what order should we rule out causes when fallback leaves a refusal?**

For server-side fallback (beta, header `server-side-fallback-2026-07-01`), start by reading `stop_details` and `usage.iterations` on the refused response, since those fields separate the causes. Then go from most likely to least likely:

1. A fallback model ran and declined as well.
2. The recommended model was rate limited or overloaded.
3. The refusal category is excluded from fallback.
4. The request set `"default"`, and the category had no recommended model that you can access.
5. The request is on a message thread, and the API skipped a fallback model.
6. The request has a schema (structured outputs or strict tool use).
7. The refusal came while a tool call was streaming.